The cleanup checklist of `crm-autopilot`, a skill in Anthropic's small-business plugin, covers seven items on a CRM deal. In order, they are last activity date, next step, deal stage, close date, amount, associated contacts and notes hygiene. The skill instructs Claude to work through every item, to present what it finds as a review list, and to write to the CRM only what the user approves.